Gaps too long for a 5-minute cache entry but shorter than an hour arise often on the Claude API: a person steps away and answers 20 minutes later, or a single generation or agent side-task occupies more than 5 minutes before the prefix is read again. These 5-60 minute start-to-start gaps are the sole range where the 1-hour TTL (time-to-live), set with `"ttl": "1h"` in `cache_control`, earns back its 2× write price. Claude Fable 5.2, Claude Fable 5.1 and the Mythos counterparts are a special case, since keep-alive requests are usually cheaper there.